Developers running server-to-server automation on Zoom should move to S2S (Server-to-Server) OAuth, and User OAuth is the other migration target, if they depend on an older app type that Zoom deprecated in June 2023. Apps of that kind continue to function for now, though they will eventually be sunset, and new ones cannot be created. The app type is the JWT App Type, and this status is given by the zoom-oauth skill of the partner-built Zoom plugin in the anthropics/knowledge-work-plugins repository.